A market research dashboard follows the events of a Claude Managed Agents session and marks a task done whenever the session goes idle. Some tasks marked done have no real result. Managed Agents is in beta on the Claude API and Claude Platform on AWS, and in it a refused turn also ends with a `session.status_idle` event in the session's stream. Going idle alone doesn't show that the turn succeeded.

The dashboard should inspect two fields on that event, `stop_reason.type` and `stop_details.type`, and treat the turn as refused if either one is `"refusal"`. One check isn't enough. On a refused turn, `stop_reason.type` can be `"end_turn"`, and `stop_details` can be `null` on a refused turn too. With both checks, the dashboard can label those tasks as refused.